"Restrict organization creation" is a setting in a Claude organization's Identity and access settings. When an SSO/SCIM email mismatch with Ping Identity leaves a login unmatched to a provisioned seat, an unrestricted setup lets the person bypass the organization and land on a free personal Claude account. Enabling the setting prevents that from recurring. It is part of the post-fix cleanup for Enterprise plans and Console organizations using SCIM; free accounts created earlier are removed by contacting Claude's Support team.